**Q: I'm fixing wikilinks and frontmatter on my tinydot pages. Am I right that the Tinydot plugin's tinydot-content skill covers that sort of thing?**

Yes, that's right. The tinydot-content skill, one of two skills in the Tinydot plugin for Claude, is meant for work with tinydot sites, pages, markdown content, wikilinks, embeds, frontmatter or site customization. Wikilinks and frontmatter are both named in its description. Its trigger is broad as well: the Claude marketplace listing says the skill "Activates for any tinydot content editing or publishing task." That means publishing work falls under tinydot-content along with edits to the text of a page.